SDK-based context compaction, configured with `compaction_control` in the Claude Agent Python SDK, swaps conversation history for a summary when tokens pass a threshold. Two workloads named as ideal in the November 24, 2025 Claude Cookbook tutorial are sequential processing and batch operations. Sequential processing means handling multiple items one after another, as with a queue of support tickets. Batch operations process hundreds of items, each independent of the others. The SDK approach is useful for older models or a cheaper summarization model, while server-side compaction is recommended for Opus 4.6.